Building a virtual chief-of-staff or automating payroll as a first workflow brought near-instant impact for small business owners on Anthropic's Claude SMB Tour, according to Lina Ochman's article of September 10, 2026. Reaching that point took effort: for many, the hardest step was simply getting started, because the product puts AI and agents inside everyday tools like Intuit QuickBooks, PayPal and Microsoft 365, which is a new way of working. That product is Claude Cowork.